The administrator of a university compute cluster wants researchers' assistants to submit jobs that run for hours, report how far along they are, and stop on request. So far he has written a polling script of his own.

Long-running computation is in scope for the MCP Scientific Computing Interest Group, part of the Model Context Protocol (MCP) community. The group discusses simulations, solver runs, and batch or HPC (high-performance computing) job submission, and how these map onto MCP's tasks architecture for asynchronous execution, progress and cancellation. He should also know the Tasks and Events WG (Working Group), which the interest group lists as related because Tasks are the foundation for long-running simulation and job-submission workflows in high-performance computing. His cluster scenario can be raised in the #scientific-computing-ig channel on the MCP Contributors Discord.